**Detecting that every model in a refusal fallback chain declined**

A fallback model can itself refuse, so adding the beta `fallbacks` parameter to a Claude API request does not guarantee an answer. Suppose a request goes to `claude-fable-5-2` with `claude-opus-4-8` listed as the model to retry on after a policy decline. If both decline, the signal is the final response's `stop_reason`, which equals `"refusal"`. Python code should therefore pair the check that a fallback ran with a check of that value:

```python
fallback_ran = any(
    entry.type == "fallback_message" for entry in response.usage.iterations or []
)
if fallback_ran and response.stop_reason != "refusal":
    print(f"Served by {response.model}")
```